Hana is wiring up a "Get live help" button on a university's course registration page. When a student clicks it, a shared session should begin and the page should learn the code an agent needs. According to the Cobrowse SDK API reference in the Zoom plugin for Claude, the method for this is `startSession()`, which starts a cobrowse session and is awaited:

```javascript
const session = await cobrowse.startSession();
// Returns: { pin: string, sessionId: string }
```

Here `cobrowse` is the object created by `new ZoomCobrowse(config)`. The Zoom Cobrowse SDK hands back an object with two string fields, `pin` and `sessionId`. Hana's button handler therefore awaits the call and then reads `session.pin` and `session.sessionId` from the result.